**`HttpResponseFor` caching in Anthropic Java SDK 1.1.0**

`HttpResponseFor` received a performance improvement in version 1.1.0 of the Anthropic Java SDK, released on 2025-04-03: the parsed type was cached. This was the only performance improvement in that release. The features in 1.1.0 included an enum validation method, more lenient datetime deserialization and more robust union deserialization.